Sam, a high school teacher, opens an incognito chat with Claude and asks for a downloadable worksheet plus a quick script to shuffle quiz questions and run it. Claude talks through the ideas, but no file arrives and nothing gets executed. The limit comes from the chat type. For people with the unified Claude experience, where chat and Cowork are combined and the message box shows no separate **Chat** and **Cowork** options, Claude can't create files or run code in incognito chats. Sam should describe the job in a regular conversation instead. There, on a plan that includes Cowork (Pro, Max, Ultra, Team, or Enterprise), it begins as a chat and moves to the cloud when it needs to run code or work with files.